**What extra data shows up in requests to our gateway once we turn on `inferenceGatewayAutoModeServerChecks`?**

With that key ("Server-side Auto mode checks") on in Claude Desktop on 3P, two kinds of requests change: Auto requests, and Manual requests from the Claude tab. They carry an `anthropic-beta` value and `safeguards`. The `safeguards` are session details such as rules, folder paths and a user name, sent so that your provider can check risky actions.

The scope widens later. A built-in check reviews some risky actions until Anthropic ends it. After it ends, other modes can send the same details too, for browser actions, wherever Auto mode is allowed. The key is deprecated for Auto mode in favor of **Allow Auto mode**.